**Cache breakpoints in `run_task()`**

`run_task()` is the Python agent loop in the Claude Cookbook's latency optimization guide for the Claude API. It caches the system prompt, then on every call sets prompt cache breakpoints on the last content block of two user turns, the first and the newest. `cached()` is the notebook's own helper for marking a block. The breakpoints go on a copy, `messages = list(history)`, so the stored history never carries an old one.

```python
system = [cached({"type": "text", "text": prompt})]
# inside the loop
messages = list(history)
for k in {0, len(messages) - 1}:
    *before, last = messages[k]["content"]
    messages[k] = {"role": "user", "content": [*before, cached(last)]}
```